An operations lead is drawing a diagram for her team of how their automated pitch-book system is organised. She has two questions: how many helper agents are there, and which of them was given the file-writing tool?

In the Pitch Agent managed-agent template from Anthropic's anthropics/financial-services repository, there are three leaf workers, the sub-agents among which the task is split. They are named `researcher`, `modeler` and `deck-writer`. Exactly one of the three holds the `Write` tool, and that worker is `deck-writer`. Neither `researcher` nor `modeler` has `Write`. The template's README says the split among workers is mainly about parallelism and artifact isolation, so her diagram should show three boxes with `Write` marked on `deck-writer` alone.